Per-directory skills in Claude Code give Claude procedures that are specific to one area of a codebase. They load only when relevant. In a monorepo, a package can have its own `.claude/skills/` folder:

```text
packages/
  api/
    .claude/skills/
  web/
    .claude/skills/
```

Here the API package and the frontend package each hold their own procedures. In a large single tree, a subsystem directory such as `src/backend/` takes the place of the package.